A developer at a wedding-photography studio parsed his Google service account file into a dictionary and made a Python list of OAuth scopes. He planned to send both as they were when giving Claude access to the studio's Google Cloud Storage files.

The Claude Tag API (beta, Claude Enterprise organizations only) wants strings in both places. For a Bundle credential of type `gcp_service_account_key`, the `auth` object has two required fields. `key` is secret and holds the text of the service account's JSON key file as a string. `scope` holds one or more OAuth scopes; several are separated by spaces.

In Python, reading the file without parsing it gives the right form:

```python
from pathlib import Path

auth = {
    "type": "gcp_service_account_key",
    "key": Path("service-account-key.json").read_text(),
    "scope": "https://www.googleapis.com/auth/devstorage.read_only",
}
```

Responses omit `key`, since it is secret.